**Q: I keep seeing `/employment-legal:investigation-add` mentioned. What is it, and where does it come from?**

It is a skill in the Employment Counsel plugin, whose directory and command prefix are `employment-legal`. The plugin lives in Anthropic's GitHub repository anthropics/claude-for-legal and covers in-house employment law workflows.

The skill's job is to add data to an investigation log that is already open. That data can be documents, interview notes or observations. You name the matter, supply the new material, and Claude works it into the log for that investigation. As with everything the Employment Counsel plugin produces, the output is a draft for attorney review and not a legal conclusion, so a lawyer still reviews, verifies and decides.